**Forecasting the bill for a contract-review feature**

A team adding PDF uploads to an app built on the Claude API needs to know which line items to forecast. There is no per-document or PDF-specific surcharge to add. What varies is the token count, which rises with more extracted text and with more pages. A short, sparse file therefore comes to fewer tokens than a long, dense one. Those tokens are charged under standard API pricing.